**Making a Slack data agent fail cleanly**

A data agent can fail confusingly, with a query that silently runs against the wrong project or an auth prompt relayed somewhere it shouldn't be. It can also fail cleanly: "I can't reach the warehouse from this surface; here's why". To get the second outcome, Anthropic's data team documents the connection path inside the skill file itself, spelling out authentication for CLI, direct API and MCP server connections. Clement Peng and Lily Zhao reported on August 13, 2026 that this is a dedicated part of the warehouse skill used by Claude Tag.